**My teammate says switching off only the up-front thinking makes every Claude reply appear sooner. True?**

Only for some replies. Up-front thinking is the thinking a model does before its reply begins, and turning off just that part is a lever on time to first visible output, meaning how long a user waits before seeing anything. It helps only where replies would otherwise open with a long think. If your Claude API traffic already starts answering with little thinking, there is little wait to remove. The setting isn't free either: it can cost quality, so test it on your eval. Availability varies too, since some Claude models accept it at some effort levels and others reject it.